While reviewing her tmux settings, a site reliability engineer named Amara finds `allow-passthrough` set to `all` and `focus-events` turned off. She runs tmux inside Ghostty and wonders which setting explains why a Claude Code mod's dashboard picture shows up as dimmed text.

A mod draws pictures with the `Image` element, and inside tmux it depends on both options. `focus-events` must be `on`. `allow-passthrough` must be `on` too, with one allowance: when tmux runs inside kitty or Ghostty, `all` is also accepted. Inside iTerm2, the value has to be `on`.

In Amara's case `all` is fine, and `focus-events` is what needs changing. She runs `tmux set -g focus-events on`, detaches, attaches again, and restarts Claude Code. These options are only part of the requirements, which also include Claude Code v2.1.310 or later and tmux 3.3 or later.